Desmond volunteers for a community newsletter and owes the editor a well-sourced piece on a regional dish. He has thirty browser tabs open and no record of which claim came from where.

Research in Claude is built for a thorough investigation like his. Desmond enables Research from the (+) menu in the chat bar and asks his question. It pulls from all relevant connected tools and the web, then delivers a comprehensive report with citations, so he can see the sources behind the statements. He should plan for a wait: most reports finish in 5 to 15 minutes, and a complex investigation can take up to 45 minutes. Claude works in the background as it searches.